**Q: Compaction message shows 0 input and 0 output tokens. Free? And where's the summary text?**

It isn't free; the cost is reported somewhere else. With the `compact-2026-09-04` beta, the Anthropic Python SDK tool runner (`client.beta.messages.tool_runner()`) yields the compaction response through your loop just like any other message. Its top-level `usage.input_tokens` and `usage.output_tokens` are both 0, and what the compaction consumed appears in `usage.iterations`. You can recognize the message by `stop_reason == "compaction"`, and the summary sits in `message.content[0].content`:

```py
for message in runner:
    if message.stop_reason == "compaction":
        print(message.content[0].content)
        print(message.usage.iterations)
```

This response also isn't counted towards the runner's `max_iterations`, so compacting doesn't use up one of your iterations.